**Q: How do I restrict Claude Code's sandboxed shell commands to our git server and package mirror only? And is it safe to be generous with the list?**

Use these two keys in managed settings, with your own hosts:

```json
{
  "sandbox": {
    "enabled": true,
    "network": {
      "allowManagedDomainsOnly": true,
      "allowedDomains": ["git.example.com", "packages.example.com"]
    }
  }
}
```

The sandbox network proxy then refuses any host you haven't allowed in managed settings. That includes hosts Claude names for a command in auto mode.

Don't be generous. List only the hosts your developers need, since sandboxed commands can send data to any host you allow. The proxy also filters by hostname, and that can leave room for domain fronting.